**Telling a Managed Agents session which container template to use**

A Claude Managed Agents session names two things when it is created: the agent, and the container template the agent will run in. The second is supplied through the `environment_id` argument of `client.beta.sessions.create` in the Python SDK. Its value is the `id` of an Environment, the resource that represents the container template, which `client.beta.environments.create` returns.

```python
env = client.beta.environments.create(name="ticket-triage-env")
session = client.beta.sessions.create(agent=AGENT_ID, environment_id=env.id)
```

In this example `AGENT_ID` is passed as a plain string, so the session runs the agent's latest version.